Matching the topic is what triggers loading. If a developer who has installed the plugin from the open-source Claude for commerce blueprint discusses merchant operations in Claude Code, the skill on merchant operations loads. Conversations about evals, trust and safety, UI as tools, prompt caching, or the architecture of a commerce agent work the same way. Those six subjects correspond to the six skills that the Claude Code plugin carries alongside its four commands.